Three kinds of ID need three different routes when exporting Claude Enterprise files with the Compliance API. A plain-text project document, attached as `project_doc`, is read with Get project document content or described by Get project document metadata. Any entry under a message's `generated_files`, whatever its prefix, is accepted by Download a Claude-generated file and Get generated-file metadata. An entry under `files`, or a `project_file` attachment, belongs with Download file content or Get file metadata.